A developer who wants to know how many requests and tokens per minute their organization may use on the Claude API can look the values up in the Claude Console. The URL to open is `https://platform.claude.com/spending/rate-limits`, which sits under the `/spending/` path even though it concerns throughput. That address leads to the Console's Rate limits page.